Any one model may have blind spots in its training data, and Delivery Hero deliberately uses several models as code reviewers to lower the chance that such gaps get through. Code produced by Herogen, the company's autonomous software delivery agent, is examined from different perspectives by a group that contains both Claude and Gemini, and a human performs the final check afterward. The Claude case study on Delivery Hero calls this group a "council of agents."